A developer of a tutoring app on Claude Managed Agents wants students to see an explanation appear as it is written, along with an indicator when the agent starts thinking. A first attempt also asked for previews of `agent.tool_use`, and the request came back with a 400.

Live previews, which show activity while the model is still generating, are switched on per stream connection through the `event_deltas[]` query parameter. The parameter is repeated once for each event type to preview. Only two values are accepted, `agent.message` and `agent.thinking`. Any other value returns a 400, and so does a request with more than 100 values.

Dropping the tool value fixes the request:

```
GET /v1/sessions/{id}/events/stream?event_deltas[]=agent.message&event_deltas[]=agent.thinking
```

Because the choice belongs to the connection and not to the session, every new connection that wants previews has to send the parameter itself.